A budget spreadsheet built from Claude Haiku 4.5 usage goes stale once the workload runs on Claude Haiku 5.5. Large images consume more visual tokens and so cost more: a 2,000 by 1,500 pixel image takes about 2.5 times as many. A Messages API request with no `thinking` field now gets adaptive thinking, and the same words split into more tokens. An output cap tuned for Claude Haiku 4.5 might cut off an equivalent reply. The fix is to recount the prompts on the new model, recompute the cost estimates, and review `max_tokens`.